Suppose a developer opens the lite eval report for a Claude application, sees that it has no charts, and asks for one. The claude-api skill's build-eval workflow keeps the generated `report.html` as the deliverable and adds the chart separately. A request for an on-page diff or a dashboard gets the same handling. Whatever view the report lacks is supplied as an extra page alongside it, never as a replacement.